When Anthropic's Electron spreadsheet sample asks for an API key on its first launch, answering that prompt is a valid way to finish setup. The app, called the Excel Demo, is built on the Claude Agent SDK for local development and needs an Anthropic API key to be configured. A developer who prefers to supply the key ahead of time can instead set an environment variable, and the name of that variable is `ANTHROPIC_API_KEY`.